Amara runs IT for a recruiting agency and is setting up an app that will read interview bookings from Zoom. She hopes one broad permission will cover every scheduling call, so that she can fill in the permissions once and move on.

The Scheduler reference in the Zoom plugin (a partner-built Claude plugin in anthropics/knowledge-work-plugins) advises against assuming that. Scopes, the named permissions an app requests, are defined per operation in the Zoom Scheduler API, and the reference notes that they frequently use granular scope names. Its endpoint tables list methods, paths, summaries and operation IDs, without scopes. The instruction it gives is to check the Zoom API Hub operation page for the exact scopes before implementation. Amara should therefore look up each operation she plans to call, such as `list_scheduled_events` and `get_scheduled_events`, and note its scopes before writing code.